**Q: What does the grant-rfp-writer skill want me to check before I start drafting a proposal, and in what order?**

The grant-rfp-writer skill belongs to Anthropic's Small Business plugin, published in the GitHub repository anthropics/knowledge-work-plugins. Its go/no-go reference sets out five checks to run before anyone writes a word of a grant application or RFP (request for proposals) response. They are ordered by how fast each one kills a bid:

1. Eligibility
2. Mandatory qualifications
3. Compliance mechanics
4. Capacity to deliver
5. Fit and odds

Eligibility leads because a single miss there ends the bid. Fit and odds sits last because it is reached only when the four checks before it have passed.